**Multi-hop reasoning over a knowledge graph built with Claude**

A knowledge graph stores entities as nodes and typed relations as edges. The Claude Cookbook guide "Knowledge graph construction with Claude" builds one in Python from six Wikipedia summaries about the Apollo program, and it names multi-hop reasoning as the reward for the effort. A multi-hop question is one whose answer requires chaining facts that never occur together in any single document. The guide's example is "Which locations are connected to people who flew on Apollo 11?"

Two earlier stages must both succeed before such a question can be answered. The first is extraction, in which `claude-haiku-5-5` pulls entities and relations out of each document. It has to find person→mission edges in one document and person→location edges in another. The second is entity resolution, in which `claude-sonnet-5-5` clusters different names for the same thing into one canonical node. It has to unify the person nodes, because the two sets of edges meet only at a shared node. If "Edwin Aldrin" and "Buzz Aldrin" remained separate, an edge attached to one name would not connect to an edge attached to the other.

At query time, a relevant subgraph is serialized as triples, one subject–predicate–object statement per line, and placed in the prompt for Claude to reason over. Each line is produced from an edge of the subgraph `sub`:

```python
lines = [f"({s}) --[{d['predicate']}]--> ({t})" for s, t, d in sub.edges(data=True)]
```

The guide sends the question to `claude-sonnet-5-5` twice. It asks first with no graph context, which gives a point of comparison, and then with the triples included.